**Where to find each part of the security reviewer's code**

False positive filtering in the claude-code-security-review repository involves two files: `findings_filter.py` has the logic, and `claude_api_client.py` is the Claude API client used for it. The main audit script for GitHub Actions is `github_action_audit.py`, and the security audit prompt templates are in `prompts.py`. JSON parsing utilities are in `json_parser.py`, Python dependencies in `requirements.txt`, and test suites in files matching `test_*.py`. Tooling to test Claude Code on arbitrary PRs is in `evals/`. All of these sit inside the `claudecode/` directory.